**Q: AWS is AWS, right? I planned one config value for Claude Sonnet 5.6 shared by our `InvokeModel` code and our Claude Platform on AWS code.**

One value won't cover both, because they identify the model differently:

| Where you call it | Claude Sonnet 5.6 ID |
| --- | --- |
| Amazon Bedrock, `bedrock-runtime` endpoint | `global.anthropic.claude-sonnet-5-6` |
| Claude Platform on AWS | `claude-sonnet-5-6` |

The prefixed ID is for `bedrock-runtime`, the endpoint behind both the `InvokeModel` and `Converse` APIs. Its `global` part lets AWS route your requests worldwide; holding them to one geography needs that geography's prefix, which the model might not take. Claude Platform on AWS takes the plain ID with no prefix, so store the two values separately.